An administrator who wants approval required before each web fetch in Code sessions of Claude Desktop on third-party (3P) can't get that from the egress allowlist `allowedEgressHosts`, which doesn't block fetches to unlisted hosts there. The control for this is the value `"ask"` for `WebFetch` in `builtinToolPolicy`. Users of the Claude tab are affected too, since the same policy entry covers fetches in that tab.